# Code review: reading extension settings in an MCP server (TypeScript)

A Model Context Protocol (MCP) server checks whether the client supports the `io.modelcontextprotocol/ui` extension, an optional addition to the core protocol. The review applies SEP-2133 (Final, created 2025-01-21), a historical record of the extension design that the current MCP specification overrides where they differ.

```typescript
const hasUISupport = clientCapabilities?.extensions?.[
  "io.modelcontextprotocol/ui"
]?.mimeTypes?.includes("text/html;profile=mcp-app");
```

**Negotiation pattern: approved.** Looking up an extension identifier in the `extensions` capability map is the pattern SEP-2133 specifies. The official extensions ext-apps and ext-auth already used the same patterns for capability negotiation and identifiers.

**Validation: change requested.** The `mimeTypes` value comes from the client, and the code assumes that it is an array. Clients and servers SHOULD treat new fields or data introduced by an extension as untrusted and SHOULD validate them comprehensively. A shape check is a first step:

```typescript
const mimeTypes =
  clientCapabilities?.extensions?.["io.modelcontextprotocol/ui"]?.mimeTypes;
const hasUISupport =
  Array.isArray(mimeTypes) &&
  mimeTypes.includes("text/html;profile=mcp-app");

if (hasUISupport) {
  // Register tools with UI features
} else {
  // Register text-only fallback
}
```

**Compatibility: keep the `else` branch.** The author asked whether adopting extensions could break clients that speak only the core protocol. The framework is purely additive, so it raises no backwards compatibility concerns with the core specification. An individual extension can still have concerns of its own, and the text-only branch serves clients that lack the UI extension.

**Security scope: a note for extension authors.** Validating input is the implementer's part. The extension itself carries a stricter duty, since it MUST implement all related security best practices in the area that it extends.